# Test plan: a service that wraps the Claude Enterprise sign-out endpoint

This plan covers an internal service that calls the beta Admin API endpoint `POST /v1/organizations/users/{user_id}/sign_out` over HTTP for a Claude Enterprise organization. Each row gives a condition, the response the endpoint returns for it, and the behavior to assert in the service.

| Condition | Response | Assert that the service |
| --- | --- | --- |
| First request for a member | 200 | Records the sign-out as completed |
| Repeat request with nothing left to end | 200 | Treats it as success |
| Repeat request after the member signed in again | 200 | Reports that any session, trusted device, or OAuth token gained since the first request was ended |
| `anthropic-beta` value omitted | 400, with a message naming the value | Shows the message and corrects the request |
| Path `id` lacks the `user_` prefix | 400 | Flags the malformed ID |
| ID isn't a member of the organization | 404 | Reports an unknown member |
| Organization over the rate limit | 429 | Waits as `retry-after` directs, then resends |
| A needed service is temporarily unavailable | 503 | Resends to end the rest |

Three assertions need more than a status check.

First, the success report must not claim too much. A 200 leaves two steps unconfirmed: removing the member's push-notification registrations and clearing the record of browsers where they skipped two-step verification. The report should list both as unconfirmed.

Second, the 503 path should not assume the attempt was undone. Whatever the request ended before the failure stays ended.

Third, the 429 case should not model a sign-out quota. Sign-out has no limit of its own and counts against the rate limit that Admin API endpoints share.

The required header for the passing cases is `anthropic-beta: admin-user-sign-out-2026-10-08`.